The backlog at an airline catering firm holds a ticket for a new connector. The security team wants a warning whenever someone signs off on a risky Claude setting. The developer notices that the firm, on Claude Enterprise, already pulls the whole Compliance API Activity Feed into its security information and event management (SIEM) system.

Those sign-offs are recorded on the Security posture page in claude.ai, and changes there reach a SIEM as Activity Feed events. Ingesting the whole feed means the firm receives them already, although Anthropic's SIEM guide lists two things to check in that case. Reading them takes the `read:compliance_activities` or `read:org_audit` scope.

The developer can build alerts for risky changes on these events, normalize them to the Open Cybersecurity Schema Framework (OCSF), and show who accepted which risk, when, and until when.